A developer building an invoice-matching agent has been given one long-lived key for the company's model proxy, which looks for it in the `x-api-key` header. The first draft of the settings file for the self-hosted Claude Managed Agents server has the key pasted in as text.

Under `inference.provider: gateway`, the key goes in an environment variable, and the settings file names the variable, never the value. The `inference.credentials` block does this:

```yaml
inference:
  credentials:
    supplier: env
    env: { var: LLM_GATEWAY_KEY }
    send_as: { header: x-api-key }
```

With `supplier: env`, the server reads the key from `LLM_GATEWAY_KEY`. The `send_as` setting names the header that carries the key. Without `send_as`, the server sends `Authorization: Bearer <key>`, so this gateway needs the line. On Docker Compose, the variable must also be passed to the server.